**Q: Someone told me the initiating-coverage skill expects several hundred words on each executive, not a quick line apiece. True?**

A: True. In Anthropic's anthropics/financial-services repository, the skill's quality checklist calls for management bios of 300-400 words each for 3-4 executives, and it capitalizes "EACH" to make clear that the count is per person. The bios belong to the Company Overview of the initiation report, which runs 6-12 pages. That overview has to cover four other subjects as well: the company description, its history and milestones, detail on its products or services, and the competitive landscape.